**What analytics do I get for a listing in Anthropic's directory?**

That depends on the kind of listing, and you see usage in the developer portal at claude.ai/directory/manage.

A published plugin has a **Usage** tab. It shows installs, versions, how often each skill and MCP server runs, and error rates.

A listed MCP connector (a remote MCP server submitted as its own listing) has a dashboard that shows server health and usage by tool.

The plugin's **Usage** tab doesn't break out server health or usage by tool. If your plugin references a remote MCP server that you run, those figures come from submitting the server as an MCP connector too.